`/claude-api build-eval` writes both a raw `results.jsonl` and a report at `.claude/hillclimb/<flow>/report.html`, and the report is the one meant for reading per-case results. The raw JSON is an implementation detail. With only the baseline variant on disk, the report acts as a pure eval viewer: a table of cases whose transcripts open on click. In the lite report those transcripts are links to trace files.